**Q: I heard the fto-triage skill in Anthropic's claude-for-legal repo can tell me my product is cleared to launch on patents. Is that right?**

No. The fto-triage skill, part of the ip-legal (IP Counsel) plugin in Anthropic's claude-for-legal GitHub repository, performs freedom-to-operate (FTO) triage, which is a structured first look at patents that might block a product. It is explicitly not an FTO opinion. Its instructions tell Claude never to conclude that a product is clear to launch. Where something is uncertain, Claude is told to flag the issue, and patent counsel makes the decision. In the skill's own words: "This skill never concludes that a product is clear to launch. If uncertain, flag — patent counsel decides."